# Worked example: caching a long document on Claude Sonnet 5.6

An application on the first-party Claude API asks Claude Sonnet 5.6 ten questions about one 100,000-token document. With prompt caching, the API stores the processed document once (a cache write) and retrieves it on later calls (cache reads, or hits) instead of reprocessing it, which reduces latency as well as cost. The figures below cover the document's tokens only and assume that every request after the first is a hit.

**Rates.** Claude Sonnet 5.6 charges $2 per million base input tokens. A 5-minute write is 1.25x that, or $2.50. A 1-hour write is 2x, or $4. A hit is $0.10 on this model. Hit prices differ by model, so that number can't be carried over to Claude Opus 5.6, where a hit is $0.20.

**Totals for ten requests.**

- Without caching: 10 × $0.20 = $2.00
- With the 5-minute cache: $0.25 + 9 × $0.01 = $0.34
- With the 1-hour cache: $0.40 + 9 × $0.01 = $0.49

**Break-even.** One write plus one read costs $0.26 on the 5-minute cache, against $0.40 uncached, so it pays after a single read. The 1-hour cache costs $0.41 at that point. After a second read it costs $0.42 against $0.60.

**Adding US-only inference.** Cache multipliers stack with other pricing modifiers, including data residency and the Batch API discount. On Claude 4.6 and later models, `inference_geo: "us"` multiplies input, output, cache write and cache read prices by 1.1. The 5-minute total becomes $0.374 and the uncached total becomes $2.20. Default global routing leaves the standard figures unchanged.